**Running Claude Code with your customizations switched off**

Sometimes you want a Claude Code session where authentication, model selection, built-in tools, and permissions behave as usual while your additions stay off. Such a session goes without your `CLAUDE.md`, skills, plugins, hooks, and MCP servers. It also skips custom commands, agents, output styles, keybindings, and themes, along with auto memory, workflows, LSP servers, and status line and file-suggestion commands. Parts of an organization's managed configuration remain active. The flag that produces this session is `--safe-mode`:

```bash
claude --safe-mode
```